**Q: Why bother with MCP resources when a "read_document" tool already works?**

The gain is speed and efficiency. In the Model Context Protocol (MCP), a resource is data that a server exposes for direct inclusion in a prompt. When your application fetches a document as a resource and adds it to the prompt, Claude receives the document content right there in the request. That removes the need for tool calls to access the information, so interactions are faster and more efficient.

It fits well when the user has already named the document they care about, for example by typing "@report.pdf". The application can fetch that resource and send its contents to Claude along with the question.